`SDKInformationalMessage` is the TypeScript Agent SDK's generic text banner, with `type: "system"` and `subtype: "informational"`. It carries warnings, notices and other non-error status lines that Claude Code raises, plus hook feedback such as the reason a `UserPromptSubmit` hook gave for a block. Applications should render `content` as plaintext at the given `level`: `"info"`, `"notice"`, `"suggestion"` or `"warning"`.

```typescript
type SDKInformationalMessage = {
  type: "system";
  subtype: "informational";
  content: string;
  level: "info" | "notice" | "suggestion" | "warning";
  tool_use_id?: string;
  prevent_continuation?: boolean;
  tag?: string;
  uuid: UUID;
  session_id: string;
};
```